Automatic zooms, camera and screen layouts, backgrounds, blurs, highlights, overlays, background music and sound effects can all be applied to a video by Claude on a user's behalf. Tella, the video recording and sharing tool, has a Claude marketplace listing that describes this kind of finishing as its signature polish. Claude applies it through the Tella connector, which brings the user's Tella library into the chat.